Coming from years of web services, Luis wants to know which protocol version a caller speaks and what it supports. He tries to design a few "Name: value" lines to go ahead of each message his locally launched server receives.

The stdio transport of the Model Context Protocol (MCP), which connects a client to a server subprocess over `stdin` and `stdout`, has no header layer. In specification version 2026-07-28, all request metadata is carried inline in the JSON-RPC message body. The protocol version, the per-request capabilities and the client identity live in `_meta.io.modelcontextprotocol/*` fields. Client identity is optional, so his server cannot count on finding it. The method name and arguments stay where JSON-RPC puts them.

Luis should drop the prefix lines and parse each incoming line as JSON, reading `_meta` for the version and capabilities.